Data privacy, tenant architecture, organization-level key distribution, controls, and observability were the areas Cresta's team reviewed when assessing the foundation for its Conductor agent builder. The yardstick was Conductor's actual workload, which involves multi-step tasks, a substantial amount of context, and tools used repeatedly. What Cresta put through this evaluation, as Anthropic reported on October 5, 2026, was the Claude Agent SDK.